A front-end engineer at a ticketing company is adding live shared browsing to the order form. His product manager asks whether support staff will see everything a buyer types, or whether particular inputs can be kept out of their view.

The Zoom Cobrowse SDK answers this with privacy masking, which hides sensitive form fields from agents. An agent here is the support staff member who views the customer's browser session. According to the `zoom-cobrowse-sdk` skill in the Zoom plugin for Claude, masking is based on CSS selectors, so the engineer identifies the fields to hide by the selectors that match them on the page. The skill links to a Privacy Masking guide at `examples/privacy-masking.md` and to a Settings Reference at `references/settings-reference.md`, which covers all initialization settings.